A research connector determines how Anthropic's product-legal plugin treats citations, and the cold-start-interview skill has Claude advise connecting one before the first launch review. Without a research tool, the plugin flags every citation as unverified. With one, it verifies citations against a current database. In Cowork, the connector is added under Settings → Connectors. In Claude Code, the user authorizes it when a skill prompts for it.